clangd-lsp, Anthropic's Claude Code plugin for the C/C++ language server clangd, documents Linux installation through each distribution's package manager. Its README gives three commands:

```bash
# Ubuntu/Debian
sudo apt install clangd

# Fedora
sudo dnf install clang-tools-extra

# Arch Linux
sudo pacman -S clang
```

The package name changes with the distribution: `clangd` on Ubuntu and Debian, `clang-tools-extra` on Fedora, and `clang` on Arch Linux.